A procurement officer at a logistics firm is filling in the vendor record for a new AI tool. The operations department has asked for "Claude for Work", but the plan names he has been given are Team and Enterprise, and he needs to know which agreement to file against the purchase.

The names describe the same thing. A Claude for Work account is an account that a commercial customer creates on either the Team plan or the Enterprise plan. Whichever of the two the firm picks, the account comes under Anthropic's Commercial Terms of Service, so that is the agreement to record. Those terms also set the data roles: the customer is the "Controller" of the data that its Users submit, and Anthropic is the "Processor". Claude Free, Pro and Max are consumer products and are not Claude for Work accounts.